# Pairing session: why the "recently active learners" query misleads

Two engineers look at a query against the Admin API's list of Claude Academy enrollments, `GET /v1/organizations/academy/enrollments`.

**Noor:** I want everyone who studied since a given time, so I added `updated_at[gt]=2026-10-08T18:04:10Z`.

**Tomas:** The time has a time zone, which is required. You also need `order_by=updated_at` for that filter. The default is `created_at`, in `desc` order, with 20 enrollments on a page. You can raise `limit` as far as 1,000 or switch `order` to `asc`.

**Noor:** And to close the window?

**Tomas:** Use `updated_at[lt]` or `updated_at[lte]`. At the start, both `updated_at[gt]` and `updated_at[gte]` can let in enrollments that last changed slightly earlier than your time. The larger problem is that `updated_at` doesn't measure studying.

**Noor:** What does it measure?

**Tomas:** It's whichever is latest: Claude Academy recording the enrollment, the status or badge changing, or the member moving the enrollment to our organization. Someone can work through lessons all week, and it stays put unless the status changes.

**Noor:** Do the other timestamps help?

**Tomas:** They answer other questions. `created_at` is the first enrollment, and it carries the Skilljar date if the enrollment came from that former course site. `badge_issued_at` is when the member got the course's badge, or `null` if they don't have it. All three are in UTC.

**Noor:** Then I'll use lesson progress or time spent.

**Tomas:** Enrollments don't include those, and they don't include scores or quiz attempts either. Your query can be labeled "enrollments changed since" that time, but not "active learners."